**Tool runner: the usual starting point for Claude tool use**

The tool runner, part of Anthropic's SDK, runs an application's tools automatically while Claude works through a request. It manages the loop that repeats on each `tool_use` stop reason, formats the tool results, and handles retries. For most use cases this makes it simpler than manual handling and needs far less code. One case falls outside it: async tools are unsupported, and they call for a dedicated async tool loop.